A shared gateway or caching proxy in front of an MCP (Model Context Protocol) server MAY store a `tools/list` response and serve it across authorization contexts when the server has declared that it holds no user-specific data. The same permission applies to any client. In the 2026-07-28 schema, the server makes that declaration in `ListToolsResult` by setting the `cacheScope` field to `"public"`.